# How to Connect Claude to Messages and Apple Notes

Two extensions of Claude for Desktop let Claude read your text threads and save notes. Both run on a Mac. They are not iPhone integrations, so the whole setup happens on the computer.

## Steps

1. Download Claude for Desktop.
2. Open Settings in the desktop app.
3. Search for "Extensions" and click it in the results.
4. Click "Browse extensions".
5. Install "Read and Send iMessages".
6. Install "Read and Write Apple Notes".

## Where the work happens

After installation, Claude reads the message threads on your Mac and writes the notes on your Mac. Nothing has to be installed or configured on your phone. The phone stays in step on one condition: Messages and Notes must sync over iCloud. With that sync in place, a note that Claude writes on the computer is also there when you open Notes on the phone.

## What you are granting

Every connection you enable widens what Claude can access and where it can act, and these two add your message threads and your notes. Control remains with you. Claude reads only the conversations you allow it to read, and it saves only to apps you have connected, once you grant permission.

## A first request

Name the thread and the destination in plain language:

```text
Read my Messages thread with Sarah about Saturday's potluck,
research a dessert I can make Friday night, and save the
recipe and shopping list to my Notes app.
```